**Worked example: reading a Claude monthly recap against a month of activity**

Suppose a user named Dana, whose account has Claude's monthly recap, wants to see how she worked with Claude over the month, which is what the recap shows. She is on the web with the new Settings layout, so she opens Settings, chooses Wellbeing, and then Reflect. Anthropic's changelog pictures the recap on a phone with three elements: a headline for the month, the most active day, and the peak hour.

Dana's month included the following activity, and Anthropic's stated exclusions apply to each item.

| Activity | Treatment in the recap |
|---|---|
| Local Claude Code sessions on her laptop | Not included, because work that runs only on the user's own computer is outside the recap |
| An incognito chat | Left out |
| A conversation that used a health integration | Left out |
| A conversation that used her linked accounts in Personal Finance | Left out |

These exclusions fall into two groups. The first depends on where the work ran: anything running solely on Dana's own machine is absent, with local Claude Code sessions as Anthropic's example. The second depends on the kind of conversation, and the three kinds in the table are those Anthropic names among the "some conversations" that are left out.

If Dana remembers a busy day spent entirely in local Claude Code sessions, that day's local work is not part of her recap.